**DISABLE_AUTOUPDATER**

`DISABLE_AUTOUPDATER` is the environment variable that disables Claude Code's auto-updater when set to 1. The troubleshooting guide in Anthropic's `claude-code-monitoring-guide` repository lists it as one of two options for the case in which Claude Code cannot update automatically:

```bash
export DISABLE_AUTOUPDATER=1
```

The other option, which the guide lists first, is the npm permission fix: creating a user-writable npm prefix with `npm config set prefix ~/.npm-global`, adding `~/.npm-global/bin` to PATH and installing Claude Code there.